In Python, an end user's ID reaches Claude API spans through three moves: attach a context that holds the baggage, make the Anthropic SDK request inside `try`, and detach in `finally`. Never pass an email address, since the API drops a `user.id` that contains one. The entry itself is built by `baggage.set_baggage`.

```python
from anthropic import Anthropic
from opentelemetry import baggage, context

client = Anthropic()

token = context.attach(baggage.set_baggage("user.id", "4f2a"))
try:
    message = client.messages.create(
        model="claude-opus-5-6",
        max_tokens=1024,
        messages=[{"role": "user", "content": "Plan a three-day trip to Lisbon."}],
    )
finally:
    context.detach(token)
```